If your custom diff shortcuts do nothing after you run `/diff` in Claude Code, check whether the `cc-plugin-diff` mod is enabled. With the mod on, the command brings up the diff dialog. Claude Code's earlier diff viewer appears when you turn the mod off in `/plugin` and run `/diff` outside fullscreen rendering. That earlier viewer is the sole target of actions such as `diff:dismiss` in the `DiffDialog` keybinding context.